**Can I create a Managed Agents session and set its goal in one call? I was about to add `outcome=` to `sessions.create()`.**

One call is possible, but not that way. In Claude Managed Agents (beta), `outcome`, `rubric` and `description` don't belong on `sessions.create()`. An outcome, your statement of what "done" looks like plus a rubric for the grader, is always sent as a `user.define_outcome` event.

The two-step route is to create a normal session and then send the event, in Python with `client.beta.sessions.events.send`. The one-call route is to pass a single `user.define_outcome` inside the session's `initial_events` array. It is still the same event under the same rules. The whole create is rejected with a 400 if that array holds more than one `user.define_outcome`, or one without a `rubric`.